**Reading a hillclimb results page from the top down**

In the Claude API eval workflow, a hillclimb improves an application in rounds: a session proposes a change, and the resulting variant is scored on train cases and on a held-out test split. Besides the standard `report.html`, the workflow allows an extra results page, a single static HTML file. Its order is fixed, so a reader always knows where to look.

Start with the variant table, which comes first and has one row per variant. Reading across a row, you find a one-line description of what changed, the held-out score with its interval, the train score, and the guardrail and cost columns carried over from the hillclimb status table. One row is marked as the best variant.

Next, notice what is emphasized. Colour and bold are used only for changes that clear noise, so a plain number that is slightly higher than its neighbour is not being claimed as a gain. Beside each score sits the qualifier that tells you how far to trust it: either an interval or the words "within noise".

The case table follows, with one row for each eval case. It shows where a variant's overall movement came from.

When a number surprises you, click it. A cell links to its trace file wherever such a file exists, so a score leads back to its evidence. A user can follow those links freely while reading, but the session that proposes changes does not open test-split files and reads no transcripts itself.